**The `run(call)` helper: executing a custom tool for Managed Agents (Python)**

`run(call)` executes a custom tool, meaning one that the client's own code carries out, and reports back to the Claude Managed Agents session (beta namespace) with `user.custom_tool_result`. An exception doesn't stop the reference loop (Python 3.11+, `anthropic` 2.19.0+). It becomes the text `Tool failed: {error}` with `is_error` True, while empty output is replaced by `(no output)`. Here `send` wraps `sessions.events.send`.

```python
is_error = False
try:
    text = await call_tool(call.name, call.input)
except Exception as error:
    text, is_error = f"Tool failed: {error}", True
await send({
    "type": "user.custom_tool_result",
    "custom_tool_use_id": call.id,
    "content": [{"type": "text", "text": text or "(no output)"}],
    "is_error": is_error,
})
```